**Hard denies in Claude Code auto mode**

Hard denies are a category of actions that the classifier in Claude Code's auto mode is designed never to approve. Data exfiltration, like sending code or secrets somewhere external, sits in this category. Running such an action requires switching out of auto mode or running the command yourself. Hard deny rules are customizable via settings, so an organization can add more rules for actions it never wants allowed, even when its own users request them. Anthropic listed the feature in August 2026 among recent auto mode additions.